For local development against the Claude API in Java, the recommended client is one that keeps the API key out of the code and picks up credentials from the environment. The Anthropic Java SDK builds such a client in one line. The variable has the type `AnthropicClient`, and the default factory call that produces it is `fromEnv()` on `AnthropicOkHttpClient`:

```java
import com.anthropic.client.AnthropicClient;
import com.anthropic.client.okhttp.AnthropicOkHttpClient;

AnthropicClient client = AnthropicOkHttpClient.fromEnv();
```